**Decision Guide: Where to Start with the Descrybe Connector**

The Descrybe Connector, part of the Descrybe Legal Engine plugin for Claude, offers several ways to reach U.S. case law. The fitting entry point depends on what a researcher already holds. The capabilities below are those stated in the plugin's marketplace listing, each paired with the tool whose name matches it.

**A question, but no cases yet.** The connector can help analyze a legal research question. Its tool list includes `analyze_legal_question`.

**A legal idea to explore.** When the goal is to see cases that deal with a concept, the connector can search by legal concept, and `search_cases_by_concept` is the tool named for that kind of search.

**Specific language.** A researcher who knows particular words can have cases searched by exact wording. The tool list includes `search_case_text`.

**A pointer to one case.** The connector can find a case from a citation, and it can also work from what the listing calls "messy references". The tool `find_case_from_reference` carries the matching name.

**A block of text that mentions authorities.** The connector can extract authorities from pasted text, and `extract_case_references` appears among its tools.

The first three entry points suit a researcher who has not yet identified particular cases. The last two suit one who already has references to cases, either singly or inside a longer text.